# Comparing the four capabilities of Legora

Legora, a legal platform offered on the Claude Marketplace, lists four things that its users can do: legal research, contract review, due diligence, and drafting. The table sets them side by side, following the provider's description in the Marketplace listing.

| Capability | What it does | What the user gets |
|---|---|---|
| Legal research | Searches across regulatory sources and case law | Findings organized by jurisdiction |
| Contract review | Identifies deviations from standard terms | A prioritized list of issues to address |
| Due diligence | Reviews transaction documents at volume | Flags on what needs a closer look |
| Drafting | Generates agreements and memos in first-draft form | Drafts that reflect the firm's own conventions |

Each capability shapes its result differently, according to the listing. Research arranges findings by jurisdiction, contract review ranks issues by priority, due diligence singles out items for further attention, and drafting follows the conventions of the user's firm.

Contract review and due diligence are the closest pair, since both examine documents and point to things a lawyer should attend to. They differ in emphasis. Contract review measures against standard terms, while due diligence is described by its material, transaction documents, and by its scale, "at volume."

Drafting stands apart because its output is a new document. The listing is specific that these are first drafts, and it names two document types, agreements and memos.